**Two ways to stream in the Claude API Python SDK**

Streaming delivers a response from the Claude API piece by piece while the model generates it. The Python SDK offers a helper and a low-level form for this.

The helper is `client.messages.stream()`, used as a context manager. Its `text_stream` attribute yields chunks of text:

```python
with client.messages.stream(
    model="claude-opus-5-6",
    max_tokens=64000,
    messages=[{"role": "user", "content": "Write a story"}]
) as stream:
    for text in stream.text_stream:
        print(text, end="", flush=True)
```

This is the recommended choice. The helper accumulates state as events arrive, which is why it can offer `get_final_message()`, the assembled message, alongside `text_stream`.

The low-level form skips the helper. Passing `stream=True` to `client.messages.create()` returns an iterator of raw events:

```python
for event in client.messages.create(
    model="claude-opus-5-6",
    max_tokens=64000,
    messages=[{"role": "user", "content": "Write a story"}],
    stream=True,
):
    print(event.type)
```

The trade is memory against convenience. The raw iterator uses less memory, but the SDK does not build a final message from its events. A program that needs the complete message after the stream ends either assembles it alone or uses `messages.stream()`. The low-level form fits code that needs only the events themselves and wants a smaller memory footprint.